**When Claude gathers material for a 3P update, what date ranges does it use for each section?**

Two windows are used, split at today's date. The 3P updates guide in the internal-comms skill of Anthropic's anthropics/skills repository tells Claude to collect as much context as it can for the period being covered, and it assigns the ranges section by section. Progress, which records accomplishments, takes anything between a week ago and today. Problems, which records what is slowing the team, uses that same past week. Plans is the only forward-looking section, and it takes anything from today through the next week.